**Q: Shortlist is Claude Opus 5.5, Fable 5.1 and Sonnet 5.6. Our product ships on whatever cloud the buyer uses. Which has the fewest gaps for changing effort between turns?**

Claude Opus 5.5 has none. It is on the per-message effort list for the Claude API, both Google Cloud options, both Microsoft Foundry hosting options, Amazon Bedrock, Amazon Bedrock (`bedrock-runtime`) and Claude Platform on AWS.

Your other two candidates each miss one list. Claude Fable 5.1 is unlisted on Microsoft Foundry (hosted on Azure), while Claude Sonnet 5.6 is left off Amazon Bedrock's three-model list, though `bedrock-runtime` has it.

The feature, which sets a new effort level through a system message in the Messages API, is beta everywhere and needs `mid-conversation-output-config-2026-07-01`, placed in the body's `anthropic_beta` array on `bedrock-runtime`. Managed Agents doesn't offer it.